Kate Hostetler, Senior Product Marketing Manager at Miro, described Miro's shared skills as "a critical piece of team infrastructure" in Anthropic's Q&A on how Miro's champions use Claude Cowork. Her reasoning concerned scale. Once a whole team is building workflows, she said, you can't personally check every output. Quality standards therefore can't live in someone's head or in a review step at the end. They have to live in the skills themselves, so that they travel with the work no matter who runs it.